**When Claude ignores a custom skill you uploaded**

Suppose you have uploaded and enabled a custom skill for a team report format, and Claude answers a report request without using it. The part to change is the skill's `description`, the frontmatter field in `SKILL.md` that Claude reads to decide when the skill applies. Iterate on its wording until requests that should trigger the skill do so. To tell whether an edit worked, send more triggering prompts and look through Claude's thinking for evidence that the skill is loading.